`client.beta.organization.claude_tag.bundles.credentials.update` in the Anthropic Python SDK rotates the secret of a `bearer` Claude Tag Bundle credential, the type for an API key or token sent in an HTTP header. It takes the `apc_` credential ID, the `capp_` Bundle ID, and an `auth` object listing every header that the credential needs. The Claude Tag API is in beta for Claude Enterprise organizations only.

```python
client = anthropic.Anthropic()
secret = os.environ["NEW_BILLING_API_KEY"]

credential = client.beta.organization.claude_tag.bundles.credentials.update(
    "apc_01SvpyRQK3nN6eH9uhRA7n1q",
    bundle_id="capp_011CZkZjLP1cWxj5EtMmdgbq",
    auth={
        "type": "bearer",
        "headers": [{"name": "Authorization", "value": f"Bearer {secret}"}],
    },
)
```